A finance assistant has been told to get the team's crypto accounting tool working inside Claude by Friday, and she needs the steps in order. The tool is Breezing, and its Claude marketplace listing gives a four-step setup for the Breezing connector.

1. Sign in to Breezing.
2. Create an API key under Company settings.
3. Add the Breezing connector in Claude.
4. Paste the key on the authorization page.

The key comes before the connector because the authorization page needs it. It is scoped to the companies she chooses, with read or write permission per company, and she can revoke it at any time. If she wants more detail, the documentation is at https://learn.breezing.io/mcp/introduction.